Kofi reviews a colleague's Claude Code mod and stalls on the fallback code. It passes the event along again after a crash, and he suspects a database script could execute twice.

```javascript
on('tool.call', { tool: ['Bash', 'Monitor'] }, guard).catch(async ($, e, next) => {
  if (next.called) return next(e)
  return { deny: 'The command guard failed, so this command was not run: ' + next.error.kind }
})
```

The code is safe on that point. When the `tool.call` hook `guard` throws or times out on a Bash or Monitor call, Claude Code calls the `.catch` handler with the same event. If `guard` failed after calling `next`, the handler's `next(e)` resolves to the result already produced, the command isn't run again, and Claude reads that result. If `guard` failed before calling `next`, the handler's `deny` applies: the command doesn't run, and Claude reads the `deny` text with the kind at the end.